At month's end, a bookkeeper wants a PDF report to land on an Asana task from the command line. His other Asana writes send JSON through the `asana` helper of the asana-api skill, and he wonders whether a file travels the same way.

It does not. The skill's endpoint reference, in Anthropic's claude-tag-plugins repository, says that `POST /attachments` uses `multipart/form-data`, not JSON. Because the `asana` helper sets a JSON content type, the upload has to call `curl` directly:

```bash
curl https://app.asana.com/api/1.0/attachments \
  -H "Authorization: Bearer ${ASANA_TOKEN}" \
  -H "Accept: application/json" \
  -F "parent=TASK_GID" \
  -F "file=@-;filename=report.pdf;type=application/pdf" < /path/to/file
```

Here `parent` holds the gid, or string identifier, of the task. The file's contents arrive on stdin, under a plain name that he types himself, along with its `type`. If he is unsure of the file's type, he uses `application/octet-stream`.